**Claude Tag on a ZDR org: possible?**

It isn't. Claude Tag is one of the features automatically disabled when a Claude Code organization on Claude for Enterprise has Zero Data Retention (ZDR), the arrangement in which Anthropic does not store Claude Code prompts and responses after the response is returned, except where needed to comply with law or combat misuse. The conflict is that Claude Tag retains channel memory and session transcripts. The block is applied in the backend, so it holds whatever the client displays.